**How to create and seed a Managed Agents memory store in Python**

A memory store is the beta Claude Managed Agents resource that keeps text documents available to an agent across sessions. The steps below use the Python SDK, with `client` as the API client.

**Step 1: create the store.** Supply a `name` and a `description`. Write the description with the agent as its reader, because it is passed to the agent to explain what the store contains.

```python
store = client.beta.memory_stores.create(
    name="User Preferences",
    description="Per-user preferences and project context.",
)
print(store.id)  # memstore_01Hx...
```

**Step 2: keep the ID.** The returned `id` has the form `memstore_...`. It is the value you pass later when you attach the store to a session.

**Step 3 (optional): load reference material.** You can fill the store before any agent has run. Each document, called a memory, gets a `path` and `content`:

```python
client.beta.memory_stores.memories.create(
    store.id,
    path="/formatting_standards.md",
    content="All reports use GAAP formatting. Dates are ISO-8601...",
)
```

**Step 4: respect the size limits.** One memory can hold up to 100 kB, roughly 25k tokens, and one store can hold up to 10,000 memories. Split your material into many small files that each cover one topic, not a few large ones.

**Step 5: revise as needed.** Every memory is addressed by its path, and you can read or edit it directly through the API or in the Claude Console. That access is what you use to tune, import, and export content.